**What's the minimum gate my executor needs before it runs tool calls from a streamed Claude API response? All the tools have `strict: true`.**

Two checks, and both have to pass. First, the stream must have ended with a `message_stop` event. Second, the stop reason must be `tool_use`. Only then should your code execute the calls.

Strict tool use makes a tool's `input` follow its `input_schema`, but that guarantee applies when the stop reason is `tool_use`. If the stream finishes with any other stop reason, such as `max_tokens` or `schema_enforcement_failed`, or if it ends in an `error` event, the last call might be incomplete. In those cases, run nothing from the response, including blocks that already closed. In practice, collect the `tool_use` blocks while streaming and hold them until both conditions are confirmed.